**Q: Reading a teammate's Message Batch code, I ran into `container`, `output_config` and `metadata` inside `params`. What are they for, and do I need them?**

All three are optional in the `params` of a request sent to `POST /v1/messages/batches`, so a request is valid without them. Each has a separate job:

- `container` is a container identifier for reuse across requests. It can also be null.
- `output_config` holds configuration options for the model's output, such as the output format.
- `metadata` is an object describing metadata about the request.

The fields that every request's `params` does need are `max_tokens`, `messages` and `model`. To match batch results to requests, use each request's `custom_id`.